Can each ad set in an account exit learning on its optimisation event? That question, along with attribution settings, campaign structure and budget split, forms part of an end-to-end audit of a Facebook and Instagram ad account. On the Claude marketplace, the Meta Ads Skills by PaidSync.ai plugin handles that audit through its skill named `meta-account-audit`.